Pairing calls with results across responses is necessary once a Claude API application offers both server and client tools. A `web_fetch` call deferred behind one of your tools shows up in response one, while its `web_fetch_tool_result` shows up in a later response with no copy of the call beside it. Remember the `srvtoolu_` ID from the `server_tool_use` block, then find the result block that carries the same value in `tool_use_id`.